All ten verification checks now pass in the test suite of a wholesale bakery's ordering system, and the success branch still says `TODO`. The developer needs to know what to send back so that a café's agent can look up its support tickets.

For a workload authorization grant, the JWT that Anthropic sends on behalf of an agent in Claude Managed Agents (in beta, available by request), the success response is a bearer token. Two details matter. The token's audience is restricted to the request's `resource` value, which identifies the MCP server. The response also always includes `expires_in`, which lets Anthropic renew the token before it runs out.

```json
{
  "access_token": "eyJhbGciOiJSUzI1NiIs...",
  "token_type": "Bearer",
  "expires_in": 300,
  "scope": "tickets:read"
}
```

No refresh token belongs in this body, because Anthropic renews by signing a new grant.